**Hook timeouts with `onFailure: "block"`**

The `timeout` option on a Claude Agent SDK hook matcher is given in seconds, and the event's default applies when it's omitted. A callback that exceeds its timeout follows the hook timeout rules. Setting `onFailure: "block"` (`on_failure="block"` in Python) adds one effect: a timeout also blocks `PreCompact` and `Elicitation`. That option requires TypeScript Agent SDK v0.3.317 or later, or Python Agent SDK v0.2.177 or later.